**A fix proven on chat still has to be proven on the background agent**

Validating a history fix on an application's interactive chat path does not cover its background agent loop, even when both call the Claude API with one key. The two count as different harnesses, so each gets its own profile of breaks, its own fixes and its own validation runs. A preserved-thinking migration, the work of keeping replayed `thinking` blocks valid on models like Claude Fable 5.2, calls these distinct paths traffic classes.